Setup questions in anthropics/claude-for-legal fall into two groups. Playbook positions, review framework, house style, supervision model and similar matters are asked per plugin. Practice setting, company name, industry, what the company sells, size, jurisdictions, regulators, risk appetite and escalation names go into a shared company profile and are not asked again once that profile exists. This division is laid out in the `cold-start-interview` skill of the `regulatory-legal` plugin.